Wanting a one-line cleanup of the Claude Science desktop app on Windows, a statistician reasons that anything removed by mistake can be rescued from the Recycle Bin. He keeps a few of his own CSV files alongside his projects.

The command he's considering, `claude-science uninstall --purge`, offers no such rescue. It removes the app and permanently deletes projects, artifacts, and conversation history, along with everything else in the same folder, including his own files. Nothing goes to the Recycle Bin. To keep his work, he quits the app and leaves out the flag:

```
claude-science uninstall
```

The app has closed (standalone access ended December 16, 2026, or January 8, 2027 for Enterprise) and is no longer offered for download. Before deleting any data, he should add his work to Claude at claude.ai/move-claude-science.